`/web-setup` is the last of three steps for connecting GitHub to Claude Code cloud sessions from a terminal. First, authenticate the GitHub CLI in your shell if you haven't already:

```bash
gh auth login
```

Second, run `/login` in the Claude Code CLI to sign in with a claude.ai account, skipping this if you're already signed in with one. An API key doesn't count; `/status` should show a claude.ai account in its **Login method** row. Third, run `/web-setup` and confirm the prompt. On Team and Enterprise plans, an Owner must first turn on Quick setup.

```text
/web-setup
```